Three different entries in a pet-sitting agent's notes say what a client's dog eats, two of them disagree, and one names a brand the owner dropped long ago. The agent runs on Claude Managed Agents and saves what it learns to a memory store, the place where an agent writes notes as it works. Those writes are local and incremental, so a store used across many sessions gathers duplicates, contradictions and stale entries.

Dreams address this buildup. A dream lets Claude review past sessions and curate the agent's memory: the developer supplies the existing memory store and between 1 and 100 past sessions, and Claude produces a new, reorganized store. Dreams are in research preview on the Claude API, require an access request, and use the beta headers `managed-agents-2026-04-01` and `dreaming-2026-04-21`.